Five findings are treated as fatal to an invention disclosure at first-pass screening: a bar from a disclosure over 12 months old where foreign rights are not a concern, plain obviousness, plain abstractness under Alice (which governs US § 101 eligibility), a technology outside the company's areas of interest, and fundamental undetectability with no trade-secret path. A screen that hits one of them produces the bottom line DECLINE in the invention-intake skill, which ships in the ip-legal plugin of Anthropic's claude-for-legal repository.